**Working out which setting wins for a tool call**

When two permission settings in a Claude Agent SDK app seem to conflict, the order of checks explains the result. Hooks see a tool request first, followed by deny rules and then ask rules. The active permission mode comes fourth, allow rules fifth, and the `canUseTool` callback last. Every one of these six stages may settle the request, hand it to `canUseTool`, or let it continue, and together they make up Claude Code's permission evaluation.